Plugin marketplaces that an administrator lists in Claude Code's managed settings started updating on their own in Code sessions when Claude Desktop v20.24353.0 shipped on 2027-01-05. The change covered third-party (3P) deployments. An administrator who wants a marketplace to stay as it is has two options: pin a commit, or add `"autoUpdate": false` to that marketplace's entry.